`window.zoomCampaignSdk` being undefined is one of the issues listed in the virtual-agent web troubleshooting guide of the Zoom plugin, a partner-built Claude plugin in Anthropic's knowledge-work-plugins repository. The guide gives two checks for it. The first is to confirm that the script URL is reachable and not blocked. The second is to confirm that initialization completed before method calls are made. One check concerns whether the script can be fetched, and the other concerns the order of initialization and calls.